At a small biotech company on a Claude Team plan, a research associate had been waiting for Anthropic's science tool to reach her organization's Claude account. In mid-December she asked the person who ran the account whether anything had changed.

It had. Anthropic's changelog entry of December 2, 2026 had said that Claude Science (beta) was moving into Claude for Pro, Max, and Ultra plans first, with Team and Enterprise plans to follow. An update dated December 15 announced that Claude Science had also become available in Claude on eligible Team and Enterprise plans, once an Owner turns it on. Two conditions applied to her company: its plan had to be eligible, and an Owner had to turn Claude Science on. The update pointed to a blog post for more details.